**I'm new to building connectors. People mention a "reference ID" for failed connections in Claude. Where do I find it?**

When connecting or signing in to an MCP connector fails on claude.ai, a reference ID appears both in the error message and in the page URL. You can spot it by its prefix, `ofid_`. In the URL it looks like this:

```text
.../customize/connectors?step=start_error&flow_id=ofid_d32594c73257a651
```

To collect one, reproduce the failure on claude.ai and copy the `ofid_` value from the error URL. Include it when you report the problem to Anthropic, and do that soon, since the ID is time-limited. A failed tool call on an already connected connector is a different case and produces no `ofid_` ID.